**What goes in a monitor entry?**

*Claude Code plugin monitor: which fields, and can I pass my `${user_config.api_token}` to the script?*

Three fields are mandatory. `name` identifies the monitor and has to be unique within the plugin. `command` is the shell command, which Claude Code runs as a persistent background process in the session working directory. `description` is a short summary that appears in the task panel and in notification summaries. A fourth field, `when`, is optional and sets the start time. The entry is a strict object, so stick to those four.

The token reference won't work. A monitor `command` can't reference `${user_config.*}`, the placeholders for values a user enters through the plugin's `userConfig`. The command goes to a shell that would re-parse the substituted value, so the monitor fails with an error instead of running.